With only a few minutes before a demo, a solutions engineer named Dmitri wants a fast way to see whether his Mac video app basically works from start to finish.

His app uses the Zoom Video SDK, and the Video SDK macOS runbook in the partner-built Zoom plugin for Claude lists three quick probes, which are short tests to run before deep debugging. First, token issuance and the join flow should succeed once end-to-end. Second, audio and video publish-subscribe operations should complete with the expected callbacks. Third, leaving and rejoining should work without leaked listener or stream state.

Dmitri can request a token and join once, publish and subscribe to audio and video while watching the callbacks, and then leave and rejoin to check that no listener or stream state carried over.